A marketplace architect must serve many sellers and their staff, and she considers letting the agent pass a seller ID with each tool call. The README of merchant-mcp-server, in Anthropic's anthropics/commerce-agents repository, rules that out: neither the merchant nor the operator is ever a tool argument. The reference server acts for just one store and one operator. According to the README, a production server instead derives both from the authenticated request. It builds a `MerchantSessionContext` per connection from them, and it keys the executor, the ledger and memory by that identity. For deployment, the README says to put the server behind HTTPS, with a credential registered in a Managed Agents vault.